Marcus works in learning and development at an insurance brokerage. He is tempted to launch a rough AI practice tool to all his agents now and improve it later, assuming they will give it a second try.

Derek Sessions, CTO of Yoodli, warns against that assumption in Anthropic's case study of his company. Yoodli builds AI roleplays on Claude so that enterprise teams can rehearse high-stakes conversations. "These tools often get one real chance to make a first impression with a team," Sessions said. His reason is trust: "If the experience feels artificial or unhelpful, users quickly lose trust and are unlikely to come back." The case study presents this as why the bar for any AI-powered alternative to manager-led practice was high. By that reasoning, the first session Marcus's agents try has to feel realistic and useful.